**I'm brand new to the Zoom Video SDK and want to build my own video experience in the browser. Which repos should I look at, and is there a really tiny example?**

Three of Zoom's official repositories fit, as listed in the Zoom plugin from Anthropic's `knowledge-work-plugins` repository. The package itself is `zoom/videosdk-web`, described as the NPM package for custom video. The smallest example is `zoom/videosdk-web-helloworld`, a minimal hello world. There is also `zoom/videosdk-web-sample`, which is the Web Video SDK sample. All three sit under `github.com/zoom` in the list's Video SDK group, separate from the Meeting SDK group that covers embedding Zoom meetings.